**The end-of-turn review in Claude Code's security-guidance plugin**

Claude Code's security-guidance plugin has Claude's code changes checked for vulnerabilities while a session is still running. One of its three layers is tied to the turn, which is a single round of conversation: the user sends a message, Claude works, Claude replies, and the turn is over.

When a turn finishes, the plugin computes a git diff of everything in the working tree that changed during it. The diff is not limited to files touched by Claude's edit tools. Changes made by Bash commands and by subagents are included too. Because the layer depends on git state, it skips silently outside a git repository.

The diff goes to a separate Claude call with a fresh context and a security-focused prompt, so the instance that wrote the code does not grade itself. The reviewer begins from the diff, has no stake in the original approach, and is told only to find problems. The plugin's commit review is separated from the author in the same way, and its per-edit check involves no model at all, since it is a deterministic string match.

A model reviewer can report flaws that string matching cannot detect, for example:

- Authorization bypass
- Insecure direct object references
- Injection
- Server-side request forgery
- Weak cryptography

The review works in the background, and Claude's reply arrives without waiting for it. When there are findings, Claude is re-prompted with them and deals with them as a follow-up. Both the finding and Claude's resolution appear in the session for the user to read.

Two limits bound this layer. A review covers up to 30 changed files per turn, and it fires no more than three times in a row before control returns to the user.